Signing in to other apps with Claude (beta) leaves single sign-on (SSO) for the other app to that app's own configuration. A Claude Team or Enterprise organization that wants to require SSO in an app its users sign in to with Claude accounts uses that app's admin settings. An SSO requirement the organization has for Claude continues to apply when users log in to Claude.